A developer for a conference organizer already has a background queue ready to copy Zoom recordings. What she lacks is the piece that listens for Zoom's notice that a recording is finished and turns it into work for the queue.

The queued version of the Recording Download Pipeline, a guide in the partner-built Zoom plugin in anthropics/knowledge-work-plugins, puts that piece in a `/webhook` handler. When the event is `recording.completed`, the handler reads `uuid`, `recording_files` and `topic` from `payload.object`. It adds one job per recording file to `recordingQueue`, a Bull queue backed by Redis, passing `uuid` along as `meetingUuid`. It then answers with HTTP 200. The downloading itself is left to the queue's processor.

```javascript
app.post('/webhook', async (req, res) => {
  if (req.body.event === 'recording.completed') {
    const { uuid, recording_files, topic } = req.body.payload.object;

    for (const file of recording_files) {
      await recordingQueue.add(
        { file, meetingUuid: uuid, topic },
        { attempts: 3, backoff: { type: 'exponential', delay: 5000 }}
      );
    }
  }
  res.status(200).send();
});
```